Why does an iOS or macOS app need an API key in the Simulator when its shipped version has none? The keyless method, in which an installation proves to Anthropic that it is a genuine build and gets an access token for the Claude API, depends on a physical device. Hardware without a Secure Enclave can't perform it, and neither can the Simulator. That method is App Attest, and an API key takes its place while developing in the Simulator.